Prompts and responses are where HIPAA safeguards protect health data in the Claude API, so an application that handles protected health information (PHI) should confine it to that message content and keep it out of tool schemas. This placement rule applies to applications whose tools are marked `strict: true`. The feature is called strict tool use, and it enforces each tool's `input_schema` on the arguments Claude produces.